**Settings that don't carry over for a travel researcher**

A developer runs a trip-research agent that searches the web and reads pages about destinations. His Messages API tool definitions include `max_uses`, `citations` and `cache_control`. He plans to copy every setting across when he stops running the loop himself.

Claude Managed Agents (beta) replaces the hand-written loop, but those three Messages API fields are not available for its `web_search` and `web_fetch` tools. He should leave `max_uses`, `citations` and `cache_control` out of the agent's web tool settings, and review any part of his product that depends on them before migrating. In Java and PHP the names appear as `maxUses` and `cacheControl`.

Four other fields do carry over: `allowed_domains`, `blocked_domains`, `max_content_tokens` and `user_location`. He sets them once on the `web_search` and `web_fetch` entries of the agent toolset's `configs` array.